**Restored a user's old Claude for M365 store on Windows. Chats from our previous gateway URL are missing. Just sign out and reconnect to the old one?**

Be careful if Outlook is involved. In a third-party platform deployment of Claude for M365 without a Claude account sign-in, conversations saved under a different connection, such as an earlier gateway URL, can stay unlisted after the restore. The add-in lists them when that connection is used again.

The catch is the sign-out: signing out to change the connection deletes Outlook conversations, and restored ones are deleted too. Before signing out, have the user keep a record of any Outlook conversation they need with **⋮ > Download Transcript**.